**What recording events can my listener receive in the Zoom Video SDK for Windows?**

Three methods of `IZoomVideoSDKDelegate`, the C++ callback interface registered with `addListener`, are grouped as recording callbacks in the Windows API reference of the partner-built Zoom plugin in Anthropic's knowledge-work-plugins repository. `onCloudRecordingStatus` receives a `RecordingStatus status` together with an `IZoomVideoSDKRecordingConsentHandler* pHandler`. `onUserRecordingConsent` receives a single `IZoomVideoSDKUser* pUser`. The third is `onHostAskUnmute()`, which takes no arguments and sits in the recording group even though its name does not mention recording.

```cpp
virtual void onCloudRecordingStatus(RecordingStatus status,
                                   IZoomVideoSDKRecordingConsentHandler* pHandler) = 0;
virtual void onUserRecordingConsent(IZoomVideoSDKUser* pUser) = 0;
virtual void onHostAskUnmute() = 0;
```